During an incident, responders may open a new Slack channel and want Claude there without stopping to invite it. Claude Tag on-call, available on the Team and Enterprise plans, can bring Claude into a public channel on its own, whether the channel was created with a matching name or was renamed to one. Private channels and channels shared with another organization are never joined this way. The setting that does this is the channel-name prefix, for example `incident-`.